**Runbook: getting a very long Claude API generation to finish**

A job that asks Claude for extensive reasoning and a long answer can be stopped at three places: in the SDK before sending, on the connection while running, and at the token limit. Identify which one applies.

**Stopped before sending.** A large `max_tokens` value implies a long run. If a request is not streamed and could exceed 10 minutes, the Claude SDK can refuse it; the exact threshold is set per SDK.
*Action:* send the request as a stream, and let the SDK's helper gather the events into the final message.

**Stopped on the connection.** The stream opened, then timed out while Claude was thinking.
*Action:* find the timer that fired, in the client or in a proxy. Make it restart on every event received, or give it a larger timeout.

**Stopped at the limit.** The response arrived, but incomplete:

```json
{ "stop_reason": "max_tokens" }
```

Thinking and answer text draw on the same `max_tokens` allowance, and this value says that their sum hit it. An allowance that comfortably holds the answer often falls short once Claude reasons about a hard problem.
*Action:* decide whether the reasoning was necessary. If so, increase `max_tokens`. If not, reduce effort so that Claude thinks less.

**Stopped at the limit with no answer at all.** Thinking sometimes consumes the whole allowance.
*Action:* use Resumable Messages, the Claude API feature that lets Claude carry on with the same reasoning in a follow-up request.

The first and third cases are linked: raising `max_tokens` to cure truncation can trigger the SDK's refusal, which streaming resolves.